**Q: What's the "Ostrich Pattern"?**

In the risk assessment skill of Anthropic's bio-research plugin, the Ostrich Pattern is the habit of avoiding the scary experiment. The skill puts it to scientists as a question, "Are you avoiding the scary experiment?", and says the avoidance is human nature but a critical failure mode. The name comes from the image of an ostrich burying its head in the sand. The skill uses that image for the tendency to stay in a safe local space, work laterally, and put off facing existential risks. Watching for this pattern is one of the key principles that the skill asks users to remember.